The Meridian demo from Claude Academy, recorded in September 2026 on Claude Sonnet 5 (`claude-sonnet-5`), measured a rewrite of Claude Messages API tool definitions for a fictional engineering consultancy. It ran the same 30 questions twice on the same model. Six thin tools with one-line descriptions scored 14/30 (47%). Three consolidated tools with rewritten definitions scored 26/30 (87%). Results may differ on newer models.